**Empty `thinking` blocks must be returned too**

An empty `thinking` block from Claude Fable 5.2 is handled like any other: pass it back to the Messages API unchanged, on every turn. Returning blocks faithfully does not make them readable by an older model, however. When a router or fallback moves the conversation to Claude Fable 5.1, that model cannot read Claude Fable 5.2's blocks. The API drops them, the request succeeds, and Claude Fable 5.1 runs without that reasoning.